**`APIError` while streaming Managed Agents events (Python)**

`APIError` caught around the event stream in the Claude Managed Agents reference custom tool loop (Python 3.11+, `anthropic` 2.19.0+, beta sessions API) is fatal only for 4xx statuses other than 408, 409 and 429. Every other error leads to a one-second sleep and a fresh connection. That includes an error event delivered inside the stream, whose status is 200.

```python
while True:
    try:
        async with await sessions.events.stream(session.id) as stream:
            ...
    except APIError as error:
        status = getattr(error, "status_code", None) or 500
        if 400 <= status < 500 and status not in (408, 409, 429):
            raise
    await asyncio.sleep(1)
```